Elena develops a Windows app for online pottery classes. She wants the instructor's sound and camera to start, and a preview of the instructor's own picture to appear, but she is not sure at what moment it is safe to do so.

The Zoom Video SDK for Windows signals that moment through `onSessionJoin`, a callback of the app's `IZoomVideoSDKDelegate` subclass. The "SDK Architecture Pattern" guide in the partner-built Zoom plugin (anthropics/knowledge-work-plugins) marks it as safe for starting video and subscribing to users, and starts media there:

```cpp
void onSessionJoin() override {
    sdk->getAudioHelper()->startAudio();
    sdk->getVideoHelper()->startVideo();

    IZoomVideoSDKUser* myself = sdk->getSessionInfo()->getMyself();
    myself->GetVideoCanvas()->subscribeWithView(selfHwnd, aspect, resolution);
}
```

The audio and video helpers start Elena's own streams. For the preview, the code navigates from the session to the local user and subscribes to that user's canvas.